Seven versus seventeen is the gap in model coverage that a developer meets when looking for automatic, token-triggered conversation summaries on Microsoft's Claude offering. The count depends on where the models are hosted. The shorter list belongs to Microsoft Foundry (hosted on Azure) and the longer one to Microsoft Foundry (hosted on Anthropic). On either variant the feature is threshold compaction, a beta used through the Messages API.